**Showing Claude's words after the tools have run**

To display an answer once the SDK tool runner (beta) finishes, remember that Claude's last message arrives as a series of blocks and filter for the text ones. In TypeScript and PHP the filter compares the block's type with the string `text`:

```typescript
for (const block of finalMessage.content) {
  if (block.type === "text") {
    console.log(block.text);
  }
}
```
```php
foreach ($finalMessage->content as $block) {
    if ($block->type === 'text') {
        echo $block->text, "\n";
    }
}
```

Python writes the comparison as `block.type == "text"`, while C# calls `block.TryPickText(out var textBlock)`.